Working on a Unity project in Claude Code is what causes a set of curated Unity skills to load, and the loading is automatic. The skills in question belong to the Unity plugin, Unity's official plugin for Claude Code. Its Claude marketplace listing states the behavior in one sentence: "Skills load automatically when you work on a Unity project in Claude Code."